The experience is meant to feel like adding a new team member, one who is "fully onboarded on Day 1," in the words of Asana Chief Product Officer Arnab Bose. To achieve this, Asana gives the agent an account of its own and places it under the team's existing permissions, workflows and project structure. A task assignment, an @mention in a comment or a workflow rule sets it going. Asana calls such an agent an AI Teammate.